**What an MCP server is built for**

An MCP server is one of the two sides of the Model Context Protocol (MCP), the other being the MCP client. A developer builds the server side in order to distribute a service to other developers. Because real-world projects typically implement either a client or a server and not both, the author of such a server usually leaves the client side to the developers who connect to it.